A lawyer who is new to the plugins in anthropics/claude-for-legal, Anthropic's GitHub repository of legal plugins, needs to decide which community legal skills to install first. One skill answers that question by interviewing the user about their practice, learning what kind of lawyer they are, and then proposing and installing a starter pack. Its description presents it as the cold start for the whole ecosystem. That skill is `cold-start-interview`, which belongs to the legal-builder-hub plugin.